`auto-disabled: endpoint URL resolved to an invalid address` is a `disabled_reason` value for Claude Managed Agents (beta) webhook endpoints. It means that when Anthropic connected, the endpoint's URL resolved to a non-public IP address. The endpoint is set to `disabled` immediately in that case. After fixing the problem, you can re-enable the endpoint in the Claude Console.